**When Claude Code on Amazon Bedrock needs no credential setup**

On an Amazon EC2 instance with an instance profile, or in an Amazon ECS task with task credentials, the credential-configuration step of the manual Amazon Bedrock setup for Claude Code is unnecessary. Those are two examples of a machine that provides credentials on its own. Claude Code picks them up because it relies on the default AWS SDK credential chain, and any machine already feeding that chain qualifies for the same shortcut.